Mei-Lin, an engineering manager, is reviewing a proposal to try a language port on one file. She asks her developer how much of the project's list of migration items that file really touches, and she wants a number. The run1-toml example in Anthropic's code-migration-kit-with-claude-code shows such a number in use. In that first dogfood run, which moved the Python library toml 0.10.2 to TypeScript, the inventory had 20 rows. The selection note, selection.md, records that encoder.py exercised 10 of those 20 rows, and that the ten included both of the decisions classed as UNKNOWN. Its wording is "exercises 10/20 inventory rows incl. both UNKNOWN-class decisions". That coverage was one part of the score rationale that made the 304-line encoder.py the stress-test file. Mei-Lin can request the same two things: rows covered out of the total, and which decisions they include.